**Where Anry's visitor data comes from: questions and answers**

*What does the Anry plugin look at when it reports on visitors?*
Anry, a Claude marketplace plugin from Flowganise Pty Ltd, reads sessions recorded on the user's own site. Its listing describes the purpose as letting Claude point out where customers drop away, put a cost on each leak and suggest changes, all from what actually happened on the website and in the ads.

*Who sets up the recording?*
The user does. Sessions are recorded by a tag that the user installs on the site, and the user discloses that tag to visitors.

*What happens to text that visitors type into forms?*
According to the listing, form inputs are masked inside the browser.

*Are some visitors left out of the recording?*
Yes. The listing states that a browser sending Global Privacy Control is not recorded.

*Which part of the plugin handles questions about visitor behavior?*
The component anry-bootstrap is meant for any question about what visitors did. The same component is intended for questions about a site's revenue, conversions, paid ads performance or setup, about how the site is found on Google, and about what ChatGPT, Perplexity, Google AI Mode or Claude answer.

*Who made it, and has Anthropic checked them?*
Flowganise Pty Ltd made Anry, and the plugin holds the Verified developer tier. That tier marks plugins from developers whose identity Anthropic has verified.